**When the Agent Proxy receives a token instead of a key**

For some credentials stored in an organization's settings, what arrives at a self-hosted Agent Proxy is a derived token, and the original key remains in Anthropic's hands. How long the token lasts is decided by the provider. Two kinds of saved credential work like this for Claude Code sessions that use the proxy: private keys and Google Cloud service account keys.